The three-dot menu beside a token on a Claude Enterprise MCP tunnel's page holds the **Revoke** action, which an Owner uses to cut off a leaked token. The Owner identifies the right entry by its partial **Token** value, looking under **Setup tokens** or **Connect tokens**. One warning applies to connect tokens: every cluster or host that uses the revoked token disconnects and stays that way until it gets a new one.